Standard practice at a hotel group is a chain of three: a root signs a middle signer, and the middle signer issues server certificates. A developer follows that habit while preparing Claude's access to the housekeeping-status tools.

An MCP tunnel in Claude Enterprise asks for a shorter path. A server certificate that the hotel group issues must be signed directly by a certificate authority (CA) that is active on the tunnel. Active means three things together: the CA has been added to the tunnel, it has not been revoked, and it has not expired. Here the root is added and current, but it did not sign the server certificate itself. Adding the middle signer is no remedy, because an intermediate CA doesn't meet the required type of a private, self-signed root. The developer reissues the certificate straight from the active root.